The Summary-First Convention is a rule in the portfolio-rebalance-review skill of Anthropic's Claude for Financial Advisors plugin. It tells Claude to open the chat response with the same Executive Summary that opens the review's markdown file, using the same sentences and not a paraphrase or a second summary written for chat. Claude then offers two to four directions to go deeper, while the tables stay in the file. The directions and the question about exporting to other formats form the reply's closing pair, with nothing placed between them.